Public scores for a newly released model reveal little about how it will do on a particular scientist's work, and new models arrive frequently. A repeatable measure built from the tasks the scientist cares about addresses this, showing within minutes whether the new model does that work better. Learners create this benchmark of their own in AI Fluency for Scientists, a beta course from Claude Academy.